The `agents.update()` method, called under `client.beta.agents` in the Claude Managed Agents (beta) SDKs, edits an existing agent by versioning it. If the update changes something, such as the agent's `system` prompt, a new version is recorded and the agent ID stays the same. A session created afterward without a pinned version runs the new version. A session that already existed when the update landed stays on the version it began with. The SDK adds the `managed-agents-2026-04-01` beta header to this call automatically.